# Reference: kubectl and Utility Tools in the Kubernetes MCP Server

The Claude plugin marketplace on claude.com carries a listing for the Kubernetes MCP Server, described there as an "MCP server for interacting with Kubernetes clusters via kubectl". The server can connect to a cluster and manage it. This reference covers its kubectl-prefixed tools and its general utility tools.

## Core resource operations

The listing describes a "Unified kubectl API for managing resources" and states a purpose for six tools.

| Tool | Purpose |
|---|---|
| `kubectl_get` | Get or list resources |
| `kubectl_describe` | Describe resources |
| `kubectl_create` | Create resources |
| `kubectl_apply` | Apply YAML manifests |
| `kubectl_delete` | Delete resources |
| `kubectl_logs` | Get logs |

Getting resources and listing resources are both handled by the same tool, `kubectl_get`.

## Further kubectl tools

Five more tools carry the `kubectl_` prefix, which brings that family to eleven:

- `kubectl_patch`
- `kubectl_rollout`
- `kubectl_scale`
- `kubectl_context`
- `kubectl_generic`

## Tools outside the kubectl and Helm families

Eight tools have neither the `kubectl_` prefix nor a Helm chart name:

- `ping`
- `cleanup`
- `explain_resource`
- `list_api_resources`
- `node_management`
- `exec_in_pod`
- `port_forward`
- `stop_port_forward`

The marketplace listing gives the five further kubectl tools and these eight utilities by name in its tool list, while the written purposes cover the six core operations in the table.